A ceramics maker with a small online shop in Vietnam has never generated a developer credential and doesn't want to start. Before connecting his shop to Claude Code, he asks whether he will have to create and paste a secret key.

With the Eno.vn plugin for Claude Code, he won't. An API key is a secret string that identifies a program to a service, and the plugin's listing says that none is needed: "You sign in with your eno.vn account; no API key." The plugin works through eno.vn's hosted MCP server. MCP, the Model Context Protocol, is a way to connect Claude to outside services, and here eno.vn, a marketplace in Vietnam, hosts the server itself. What the ceramics maker needs is his eno.vn account, which he uses to sign in.